**Q: How does sign-in work for the Clear Street Studio connector, and what determines which accounts Claude can see?**

The connector's listing in the Claude marketplace makes three statements on access. First, you sign in with your existing Clear Street Studio login. Second, Claude only sees the accounts and data that your Studio permissions allow, so an account outside your permissions isn't visible to Claude either. Third, the listing says, "Every request is checked against your entitlements by Clear Street's own services." Entitlements here are the access rights attached to your login, and the check is applied to each request that the connector makes.